A single memory in a Claude Managed Agents memory store on Amazon Bedrock may have been renamed or even deleted, and its history can still be listed on its own. Neither a rename nor a deletion stops the memory's `mem_...` ID from working as a filter. Passing that ID to the beta List Memory Versions endpoint in the `memory_id` query parameter returns that memory's versions and no others.

```http
GET /anthropic/v1/memory_stores/memstore_01Wf3kQ8tZxB2mVr7HcJ4aNd/memory_versions?memory_id=mem_011CZkZ9X2dpNyB6YbtxvB6e
```